The "Canvas" view in Claude Slides, the artifact template for presentations in Claude, shows every slide of a deck at once. It doesn't give a screen reader anything to read. Screen reader users who want an overview of a deck should use the list of thumbnails instead, which is reached by pressing F6 in the editor until focus lands there.